**Questions and answers: writing conditions in hookify rules**

*Can one rule check more than one thing?*
Yes. In hookify, the Claude Code plugin from Anthropic's claude-plugins-official repository, a rule's YAML frontmatter can hold a `conditions` list. Each condition supplies a `field`, an `operator` and a `pattern`, and the rule triggers only when all conditions match.

*What does such a list look like?*
The hookify README's rule `api-key-in-typescript`, which runs on `event: file`, uses this one:

```yaml
conditions:
  - field: file_path
    operator: regex_match
    pattern: \.tsx?$
  - field: new_text
    operator: regex_match
    pattern: (API_KEY|SECRET|TOKEN)\s*=\s*["']
```

Together the two checks flag a hardcoded credential in a TypeScript file. The rule's message advises, "Use environment variables instead of hardcoded values."

*Is a regular expression the only kind of comparison?*
No. `regex_match`, which requires the pattern to match, is the most common operator, but five others exist. `contains` requires the pattern to appear in the string, and `not_contains` requires it to be absent. `equals` demands an exact string match. `starts_with` and `ends_with` test the beginning and the end of the string.

*Which field inspects a shell command?*
Bash events provide `command`, which holds the bash command string.

*And what the user typed?*
Prompt events provide `user_prompt`, the text of the prompt that the user submitted.

*What about the moment when Claude wants to stop?*
That is the `stop` event, used for completion checks. For stop events, the README's field reference says to use general matching on session state.